**I expected every streamed chunk to say which user message it answers, but most have no `user_message_uuid`. When does it show up?**

It appears only at certain points in a turn. In the TypeScript Agent SDK, `user_message_uuid` and `user_message_uuids` are optional fields on `SDKPartialAssistantMessage`, the `stream_event` message emitted when `includePartialMessages` is true. Claude Code can set them on the first stream event of a turn that isn't a ping, and can set them again when the message the turn is answering changes. Further conditions govern when they are set, so treat both as possibly absent.

One more field travels with them. If the turn continues an earlier turn that a restart interrupted, the stream events that carry these two fields also include `resume_reason`.